Before a patent claim is mapped against a product or prior art, the words whose meaning may be disputed need to be identified. Five categories get flagged: computer-implemented terms, relative terms like "about" and "substantially", functional phrases ("operable to", "adapted to", "configured to"), terms carrying prosecution history through amendments, arguments or disavowals, and terms that are coined or defined in the patent's specification. Claude is given this list in the claim construction check, Step 2 of patent mode in the `/claim-chart` skill of Anthropic's litigation-legal plugin (repository anthropics/claude-for-legal).